**How to list remote sessions created since a date (Compliance API, cURL)**

Remote sessions are conversations with Claude, such as cloud Cowork sessions and Claude Tag sessions, that Claude Enterprise organizations can list through the Compliance API. These steps build a complete listing.

1. Use a Compliance Access Key that holds `read:compliance_user_data`. Remote session requests draw on the shared Compliance API rate limit and also on a separate budget kept for these endpoints.

2. Choose the organizations. With no `organization_ids[]` parameter, the list covers every claude.ai organization the key can read. To narrow it, pass as many as 500 values.

3. Set the time window with `created_at` range parameters. The operators are `gte`, `gt`, `lt` and `lte`, and the values are RFC 3339 timestamps. This request asks for sessions created on or after June 1, 2026:

```bash
curl --fail-with-body -sS -G \
  "https://api.anthropic.com/v1/compliance/apps/sessions/remote" \
  -H "x-api-key: $ANTHROPIC_COMPLIANCE_ACCESS_KEY" \
  -H "anthropic-version: 2026-10-21" \
  --data-urlencode "created_at.gte=2026-06-01T00:00:00Z" \
  --data-urlencode "limit=100"
```

4. Read the sessions in the response's `data` array. Under the default `order_by=created_at`, the newest session comes first. A response contains at most `limit` sessions; the default is 100 and the maximum is 500.

5. Follow the pagination token. If `next_page` holds a value such as `page_AAEfMk93cXpYdGxrZXk`, repeat the request with that value as the `page` query parameter:

```bash
  --data-urlencode "page=page_AAEfMk93cXpYdGxrZXk"
```

6. Stop when a response returns `next_page` as `null`.